A model family alias in Claude Code, such as `opus`, selects a model without a version number. If organization model restrictions (Claude Enterprise plans, v2.1.187 or later) block the alias's usual model and another version of the family is permitted, Claude Code uses the newest permitted version. If every version is restricted, `/model <alias>` is rejected, while an alias supplied through `--model`, `ANTHROPIC_MODEL`, or the `model` setting starts the session on an allowed model.